**I'm new to routing between models. Claude Sonnet 5.5 is newer than Claude Opus 5, so it can reuse Claude Opus 5's reasoning, right?**

No. Each model reads a fixed set of other models' `thinking` blocks, the reasoning blocks replayed in your conversation history. Claude Sonnet 5.5 reads blocks from Claude Sonnet 5, Claude Opus 4.8, Claude Haiku 4.5 and earlier models, and from Claude Haiku 5.5. It does not read blocks from Claude Opus 5, Claude Opus 5.5, or any Claude Fable or Claude Mythos model. Moving a conversation onto Claude Sonnet 5.5 from an Opus 5-series, Fable or Mythos model makes the Claude API drop those blocks for that request as `model_binding_mismatch`, and the request still returns 200.